**Q: I like verbose logs, so I was going to leave the self-hosted Agent Proxy on its most detailed level permanently. Which levels exist, and is that fine?**

Claude Code's self-hosted Agent Proxy has two log levels, `info` and `debug`, chosen with the `SELF_HOSTED_AGENT_PROXY_LOG_LEVEL` environment variable. The default is `info`, and that's the level for normal running. Use `debug` only while you investigate a problem.

```bash
export SELF_HOSTED_AGENT_PROXY_LOG_LEVEL=debug
```

The proxy reads its environment variables when it starts, so restart it to pick up the new level. Once the investigation is over, set the variable back to `info` or remove it, then restart the proxy again.